The settings screen of a homework-help app has a dropdown for how hard Claude should work. Its developer adds an entry labeled "let the model decide" and plans to send the string `adaptive` in `output_config.effort` when a teacher picks it. That mapping is wrong for the Claude Messages API. `adaptive` names a thinking mode, the one in which Claude determines when and how much to think, so it belongs with the `thinking` parameter. The `effort` parameter takes a level, such as `low`, `medium` or `high`, that sets how much work Claude puts into the full response. The dropdown should therefore send only real effort levels, for example `output_config={"effort": "medium"}` on a Python SDK request to `claude-opus-5-6`. With adaptive thinking active, the chosen level also steers how often and how deeply Claude thinks.